**Claude Tag is replying to posts in our channel that weren't meant for it. Do we need an admin to make it wait until it's called?**

No admin is needed. Each channel has a Respond automatically setting, which decides whether Claude Tag answers messages that do not tag it. Anyone in the channel can turn that setting off by asking. With it off, Claude is mention-only in that channel, and requesters have to include @Claude in their posts to get a response. In an IT help channel, let people know about the change, because a new request posted without @Claude will no longer get Claude's automatic first reply.